A Claude user who wants to read from or manage a trust management program kept in Vanta can do so through a plugin in the Claude marketplace on claude.com, the Vanta connector. Two conditions decide which of its tools that user gets. One is the set of features enabled for the connected organization, and the other is the user's own permissions.